A new session and a vault credential carrying every scope are needed each time the test agent calls a tool to check a Keycloak realm, including the repeat call that must work after a setting is restored. The test agent is the one whose Keycloak user holds the roles of all scopes. This cycle of change, call, undo, and call again is the pattern for each Keycloak configuration test when the realm accepts workload authorization grants signed by a self-hosted Claude Managed Agents deployment.